**Q: My prompt cache isn't reusing as much of my earlier request as I expected. Does the Claude API have anything that tells me why?**

The Claude API's beta Messages reference defines a pair of request-level diagnostics types for this. `BetaDiagnosticsParam` currently carries the id of a previous response, which is used for prompt-cache divergence reporting. That id is `diagnostics.previous_message_id`, and it names the earlier request to compare against. `BetaDiagnostics` is the explanation: it says why the prompt cache could not fully reuse the prefix of the request that `diagnostics.previous_message_id` names. In short, the param type points at the earlier message, and the diagnostics type accounts for the incomplete prefix reuse.